The AI-native SDLC, in Anthropic's playbook of that name, is a reimagined software development lifecycle that combines the old control objectives with new enforcement. It is a loop instead of a linear flow, AI is embedded at each point, and handover between stages is automated. Other labels for the same shift are the agentic SDLC, the AI SDLC and agentic software development. The playbook treats traditional and AI-native as two ends of a spectrum and says most organizations sit somewhere between them.